**Q: What do I get in Claude's voice mode without paying, and does talking use up my allowance?**

As Anthropic described it in its July 23, 2026 update, the Free plan gives you voice mode with Claude Haiku, one connected tool, and all available languages. Connected tools are services such as Gmail or Slack that you have linked to Claude. Paid plans can access expanded models and all of your connected tools. As for your allowance, voice conversations count toward your regular usage limits.